A freight company's nightly job loops over its regional subsidiaries, each a child organization running a Claude dispatch assistant, to check that their access records are intact. The first region passes. The second exits with status `2`. Every pass through the loop points at the same state file.

The job runs `axt-verify`, Anthropic's open-source verifier for the Access Transparency transparency log. That log is the beta, append-only signed event record that eligible customers read through the Compliance API. One parent-organization key may read every enrolled child's log, but each child has a separate log and origin, the log's fixed name. `axt-verify` exits with `2`, a usage or configuration error, when a state file belongs to another origin.

The fix is a separate verification per child organization, each with its own state. Pass that region's organization UUID with `--org`, give it its own `--state` file, and keep the one key in `ANTHROPIC_COMPLIANCE_ACCESS_KEY`.